# Porting notes: Claude Managed Agents field names outside Python

Teams often prototype a Claude Managed Agents (beta) integration in Python and then rebuild it in another language or in shell scripts. Three names related to session events change spelling on the way.

| Purpose | Python | Other spellings |
|---|---|---|
| Filter when listing past events | `types` | `types[]` in curl, `--type` in the CLI, `Types` in C# and Go |
| Body of a `system.message` event | `content` | `Content` in C# and Go |
| Top-level system prompt on the agent definition | `system` | `System` in C# and Go, `system_` in Ruby |

**The filter.** Listing a session's events returns its full history unless you restrict it. Passing event type strings limits the result to those types. The Python version to port looks like this:

```python
events = client.beta.sessions.events.list(
    session.id,
    types=["agent.tool_use", "agent.tool_result"],
)
for event in events.data:
    print(f"[{event.type}] {event.processed_at}")
```

Two details are easy to lose: the curl name carries square brackets, and the CLI flag has no trailing "s".

**The message body.** A `system.message` event gives the agent system-level context mid-session, on models that support mid-conversation system messages. Whether the field is `content` or `Content`, it holds at least 1 and at most 1,000 text items.

**The system prompt.** Ruby code needs the trailing underscore in `system_`. Keep this field distinct from `system.message` in the ported code. The field on the agent definition sets the top-level prompt. The event adds a `role: "system"` turn to one session's system context and leaves that prompt in place.